`valid` and `total_plugin_count` summarize a `PluginMarketplaceValidationReport`, the response of Validate Plugin Marketplace Archive in the Claude Plugins API (Claude Enterprise only, excluding organizations with HIPAA readiness enabled). `valid` is true when `marketplace.json` is well-formed and a synchronization would skip no plugin. Warnings never turn it false. `total_plugin_count` gives the number of plugins that `marketplace.json` declares, and it is 0 when the file could not be read.